**There's an `AGENTS.md` pasted into the opening message of our live Claude sessions. What happens to the reasoning if I lift it out?**

All earlier thinking in those conversations becomes invalid. Preserved thinking on the Claude API checks each replayed `thinking` block against what came before it, so a running conversation's opening message should stay as last sent, just like `system` and `tools`. Moving a file out of the opening message, or out of `system`, is the recognized exception, but it is still an edit: on 2026-12-16 it was observed returning a 400 with `prefix_mismatch_behavior` set to `"error"`. If you move it, delete all earlier `thinking` and `redacted_thinking` blocks once, between tool rounds, and record that strip.